**How do I keep the Owner token out of the process list and build logs when I curl the self-hosted environment API?**

Feed the header through stdin. With `-H @-`, curl reads the `Authorization` header from standard input, so the Owner's claude.ai OAuth token never appears in curl's argument list, the process list or the build log:

```bash
curl -fsS -X DELETE -H @- \
  -H "anthropic-beta: ccr-byoc-2025-07-29" -H "anthropic-version: 2023-06-01" \
  "https://api.anthropic.com/v1/code/runners/self-hosted/pools/$ENVIRONMENT_ID" \
  <<<"Authorization: Bearer $ADMIN_TOKEN"
```

Check your curl version first. The `-H @-` form needs curl 7.55 or later. An older curl treats `@-` as a literal header and sends the request without authorization. The pattern suits both the create and delete calls for Claude Code self-hosted environments, which are in public beta on Team and Enterprise plans.